Claude Code's context window, the finite space that holds Claude's working memory, fills from several directions at once. Each prompt or message the user sends is added to it. So is every file Claude reads and every command or tool call Claude runs. The results that come back from those tool calls occupy space as well. Usage therefore grows with Claude's own activity in the codebase, and not only with the text the user types.